`"permission_error"` is the Claude API error type that accompanies HTTP 403, meaning the action is not allowed for the credential in use. `"billing_error"` goes with a different status, HTTP 402, and signals a billing or payment problem. Neither is retryable. SDK code can read these strings from the error's type accessor, which is `.type` in Python, TypeScript, Ruby and PHP, `.errorType()` in Java and `.Type()` in Go.